**Q: I've got a personal Microsoft account connected to Claude, and I see tools whose names start with "sharepoint". I figured those were useless to me since I only keep files in OneDrive. Am I right?**

They do work for you, because they point at OneDrive. With a personal Microsoft account on Claude's Microsoft 365 connector (an option on Free, Pro, Max, and Ultra plans), the `sharepoint_*` tools operate on your own OneDrive. That includes shared items that you've added to your OneDrive, so a file someone shared with you is covered once you have added it there. On a personal account these tools don't use the `Sites.Read.All` permission. SharePoint sites and pages are a separate matter: the connector's `read_resource` tool can't read those for personal accounts.